**The kitchen analogy for MCP and skills**

The kitchen analogy is how Anthropic's "Complete Guide to Building Skills for Claude" explains the relationship between MCP, which connects Claude to a service, and skills, which are folders of instructions. MCP provides the professional kitchen: access to tools, ingredients and equipment. Skills provide the recipes: step-by-step instructions on how to create something valuable. Together, the guide says, they let users accomplish complex tasks without figuring out every step themselves.